Travelers photograph restaurant menus at 2000x1500 px, and a translation app passes them to Claude Haiku 4.5 over the Claude API. The developer assumed that the model received every pixel and wants to know what actually arrives.

Claude Haiku 4.5 uses the standard vision tier, as does every Claude model other than Claude 4.7 and later. That tier allows 1,568 px on the long edge and 1,568 visual tokens per image, a visual token being a 28×28-pixel patch. A 2000x1500 px menu photo is over the limits, so it is reduced to 1269x952 px and costs 1,564 tokens. Resizing like this can make small text less legible.

On the high-resolution tier (Claude 4.7 and later models), the same photo is not resized and costs 3,888 tokens. The developer can move small-print menus to such a model, or crop photos before sending them to Claude Haiku 4.5.